**Who configures LibreOffice in the Excel demo**

Configuring LibreOffice for formula recalculation happens automatically in the Excel demo agent of anthropics/claude-agent-sdk-demos. That step takes place on the first run of the recalculation script, for example with this command from the agent folder once `.venv` is active:

```bash
python .claude/skills/xlsx/recalc.py Budget_Tracker.csv 30
```

The component responsible for this first-run configuration is the xlsx skill's `recalc.py`.